**Q: My assumption is that any Zoom user can approve whatever Classic scope my app asks for, and the suffix only changes how much data I get. Is that correct?**

No, the suffix also decides who may authorize the scope. The OAuth skill of the partner-built Zoom plugin in Anthropic's knowledge-work-plugins repository describes three levels for Classic scopes:

| Level | Access | Who can authorize | Example |
|---|---|---|---|
| (none) | Own data only | Any user | `meeting:read` |
| `:admin` | Account-wide | Admin role required | `meeting:write:admin` |
| `:master` | Multi-account | Account owner only | `user:master` |

Your assumption holds only for scopes with no level suffix. An `:admin` scope needs someone with an admin role, and a `:master` scope can be authorized by the account owner alone.